**Why is my `address` object always blank?**

*First week with the Claude API. I set `address` to type object in my structured outputs schema and assumed Claude would pick sensible keys by itself. I get an empty object back.*

Name the keys in the schema. When a field in Claude structured outputs comes back as an empty object, the fix is to list that object's keys, and for an address you know them in advance:

```json
{
  "type": "object",
  "properties": {
    "street": {"type": "string"},
    "city": {"type": "string"}
  },
  "required": ["street", "city"],
  "additionalProperties": false
}
```

For a different field whose keys you can't know ahead of time, use an array in place of the object.